**I put `COMPOSE_FILE` in `.env` to load the egress gateway for self-hosted Claude Managed Agents, but Docker Compose seems to ignore it. Why?**

Check your shell. A `COMPOSE_FILE` variable set there overrides the one in `.env`, so unset it and start the stack again:

```bash
unset COMPOSE_FILE
docker compose up --build -d
```

The line in `.env` should read `COMPOSE_FILE=docker-compose.yml:docker-compose.egress.yml`. If the shell variable was loading another Compose file that you still use, add that file to this line.

Don't try to work around the problem by writing an `egress` section in `compose.config.yaml`. The gateway's file, `docker-compose.egress.yml`, already sets the server's other `egress` settings, and the allowed hosts come from `CMA_EGRESS__ALLOWED_HOSTNAMES` in `.env`.